A library consortium's developer cannot install new command-line tools on her work machine, and she wants her book-recommendation agent in a single Python file. Claude Managed Agents setup normally uses files and `ant apply`, but the SDK is the fallback when `ant` is declined or cannot be installed.

The fallback is a one-time step: call `environments.create()`, then `agents.create()`, and save both IDs. Placing `agents.create()` and `sessions.create()` in the same unguarded block makes a new agent on every run, which is the #1 Managed Agents anti-pattern. An agent config is reusable, and only the session is per run. A single script therefore guards the creation:

```python
import os

if not os.getenv("AGENT_ID"):
    # ONE-TIME SETUP - run once, save the IDs
    # environments.create() -> agents.create()
    ...
```

Once `AGENT_ID` is set, later runs skip that block and only create sessions.